**Coming from the Messages API, I expected to pass `model` and `system` each time I start a Managed Agents session. Why is that wrong?**

Claude Managed Agents (beta) splits configuration from runs. `model`, `system`, and `tools` belong to the agent and are never set on the session. The flow is mandatory and is written Agent (once) → Session (every run): create the agent a single time, keep its ID, and reference that ID whenever you start a session. Your per-run code therefore creates sessions, not agents. For a guided setup, run `/claude-api managed-agents-onboard` in Claude Code, where the `claude-api` skill walks through this flow and produces runnable code for your language.